Before relying on the Claude API to retry a refusal on another model, check that the model ID is on the supported list. Three Fable models qualify (`claude-fable-5-2`, `claude-fable-5-1`, `claude-fable-5`), along with two Mythos models (`claude-mythos-5-2`, `claude-mythos-5-1`), three Opus models (`claude-opus-5-6`, `claude-opus-5-5`, `claude-opus-5`) and two Sonnet models (`claude-sonnet-5-6`, `claude-sonnet-5-5`). These ten are the supported models for server-side fallback, a beta feature of Claude Platform.